**Got a 403 setting a default on a colleague's plugin marketplace. Is it because it isn't connected to Git?**

Git isn't the deciding factor; ownership is. In the Plugins API for Claude Enterprise, `POST /v1/organizations/plugin_marketplaces/{marketplace_id}` sets the default installation setting (the setting that controls who can use a plugin) only on organization-owned marketplaces. A member's personal marketplace answers with `403`. Among organization-owned marketplaces, `manual` ones and ones synchronized from a repository both work.

A successful call returns the marketplace. From then on, each plugin in it that lacks an organization-wide setting of its own reports the default as its `organization_installation_preference`, and plugins added afterward do the same. The request needs an Enterprise Admin API key carrying the `write:plugins` scope.